An escape-room chain keeps the instructions for its Claude hint assistant inside a one-off Go program on a designer's machine. Colleagues want to propose edits, see what changed, and review it like any other change in the repository.

The recommended setup for Claude Managed Agents fits this wish. Agents (stored assistant definitions) and environments are written as files kept under version control, and the Anthropic CLI syncs them with one command:

```bash
ant apply
```

Hint wording changes then travel through the chain's normal review process before being synced. The Go service keeps the agent's ID and uses it to start sessions, the individual runs.

Creating these objects in code remains possible: the Anthropic Go SDK has `client.Beta.Agents.New` and `client.Beta.Environments.New`. That path is meant for cases where provisioning must happen programmatically. The escape-room chain has one assistant edited by people, so files synced with `ant apply` are the better match.